**Two kinds of item in a memory listing on Amazon Bedrock**

Code that processes a memory listing should be ready for two item kinds. A `memory` object describes one memory. A `memory_prefix` rollup marker stands for memories nested deeper, and it appears only if the `depth` query parameter was set. The server defines their order and keeps it stable. In the beta List Memories endpoint of the Claude API on Amazon Bedrock, both kinds arrive in `data`, which contains a single page.